A junior programmer is adding Zoom login to a desktop note-taking app written in Node.js. She has been told to produce a random secret and a matching fingerprint of it for each sign-in, and she wants working code.

These two values belong to PKCE (Proof Key for Code Exchange): the verifier is the random value, and the challenge is its SHA-256 hash. Zoom later hashes the verifier and compares the result with the challenge before it returns an access token. The zoom-oauth skill of the partner-built Zoom plugin in anthropics/knowledge-work-plugins gives this Node.js example:

```javascript
const crypto = require('crypto');

function generatePKCE() {
  const verifier = crypto.randomBytes(32).toString('base64url');
  const challenge = crypto.createHash('sha256').update(verifier).digest('base64url');
  return { verifier, challenge };
}
```

The verifier comes from 32 random bytes encoded as `base64url`, and the challenge is the `sha256` digest of the verifier in the same encoding.